Malik, a wedding photographer, saves scanned receipts in a folder on his laptop instead of attaching them in his accounting software. He wants to know whether those files count when he closes the month.

The month-end-prep skill in Anthropic's Small Business plugin handles this in its receipts check. After looking at ledger attachments, the skill tells Claude to scan the receipts folder for the target month if the Desktop connector is available. Claude asks the user for the path, and the default is `~/Documents/Receipts`. Malik can name a different folder if his scans live elsewhere.

Without the Desktop connector, the step still happens. The skill instructs Claude to ask the user to confirm which expenses they have receipts for, and not to skip the step silently. In that case Malik answers from his own records.